After a planning call on Zoom, a product manager wants the agreed tasks written up as a document for the team, but the details are still in the meeting's materials. He asks in what order the work should happen.

The zoom-mcp skill of the partner-built Zoom plugin, in Anthropic's knowledge-work-plugins repository, describes two steps. The first gathers the content. When that content comes from a meeting, as it does here, the Zoom MCP retrieval tools `search_meetings` and `get_meeting_assets` are used before anything is created:

```text
search_meetings
  q: "Q1 planning"
  from: "2026-03-01"
  to: "2026-03-06"
```

```text
get_meeting_assets
  meetingId: "MEETING_ID_OR_UUID"
```

The second step creates the Zoom Doc with `create_file_with_content`, which needs the text passed in as `content`:

```text
create_file_with_content
  file_name: "Q1 Planning — Action Items"
  content: "# Action Items\n\n- Owner: ..."
```

The retrieval tools are called for when the material is meeting content.